# How to create `origin/HEAD` so that `/security-review` runs in Claude Code

The `/security-review` command in Claude Code gathers its review context by diffing your branch against `origin/HEAD`. That is a local Git ref recording which branch is the default on your `origin` remote. Without it, the review stops before it starts and reports `fatal: ambiguous argument 'origin/HEAD...'`.

Git creates the ref only when the remote advertises a default branch and your fetch refspec covers that branch. A full `git clone` of a remote with commits meets both conditions. A single-branch or CI checkout does not, and neither does a remote whose HEAD points at a branch nobody pushed, or a repository whose `origin` is absent or was never fetched.

**Option 1: name the default branch.**

```bash
git remote set-head origin <default-branch>
```

This works whenever the local tracking ref `origin/<default-branch>` exists. In a single-branch clone where it doesn't, fetch the branch first:

```bash
git remote set-branches --add origin <branch>
git fetch origin
git remote set-head origin <default-branch>
```

**Option 2: ask the remote for its default.**

```bash
git fetch origin
git remote set-head origin --auto
```

The automatic form can fail in two ways:

- `error: Cannot determine remote HEAD` means the remote advertises no default branch, because it is empty or its HEAD points at an unpushed branch. Name the branch explicitly instead.
- `error: Not a valid ref` means your clone doesn't fetch that branch. Widen the refspec with `git remote set-branches --add origin <branch>` and fetch before trying again.

Once the ref exists, rerun `/security-review`.